Regulatory monitoring across forty jurisdictions that a legal team could not staff, per-account dashboards that sales managers could not get engineering cycles for, and a quarterly competitive sweep that marketing always meant to run all mattered, yet none was ever a P0. Taking on work like this, rather than speeding up existing tasks, is where Anthropic's deployment guide says functional leads tend to see the biggest return from Claude Cowork.